Sofia keeps IntelliJ IDEA on one monitor and a standalone terminal app on the other. She runs Claude Code in that separate terminal, and it doesn't see the code she highlights in the editor.

With the Claude Code plugin for JetBrains IDEs installed, there are two ways to link them. Running `claude` in the IDE's integrated terminal makes all integration features active. Since Sofia prefers her external terminal, she starts Claude Code in the directory of the project that the IDE has open:

```bash
claude
```

Then she enters the `/ide` command and selects her IDE:

```text
/ide
```

A successful connection is confirmed with a message like `Connected to IntelliJ IDEA.` From then on, her current selection or tab is shared with Claude Code.